A package that was never installed can make every model, prompt or configuration under comparison fail the same case in a Claude API eval. The resulting scores describe the environment rather than the model. Absent fixtures and unreachable services are gaps of the same kind. Some obstacles are intentional parts of a task, so a reviewer separates those from true omissions. This review is the check that the eval environment is complete and functional.